One Haiku model, two Sonnet models and three each from Opus, Mythos and Fable add up to twelve. The Haiku model is `claude-haiku-5-5`, and the Sonnet pair is `claude-sonnet-5-6` and `claude-sonnet-5-5`. For Opus the IDs are `claude-opus-5-6`, `claude-opus-5-5` and `claude-opus-5`; for Mythos, `claude-mythos-5-2`, `claude-mythos-5-1` and `claude-mythos-5`; for Fable, `claude-fable-5-2`, `claude-fable-5-1` and `claude-fable-5`. Together they form Anthropic's list of supported models for retrying refused batch requests, the practice of resending refusals from a Claude Message Batch to a different model.